**My understanding is that auto mode simply refuses an action if its safety check is unavailable. Still accurate?**

Less so than it was. As of Claude Code 2.1.339, released December 7, 2026, auto mode was changed to ask you in more of the situations where its safety check can't run, when previously it would have refused. The change covered two kinds of request: actions Claude wants to take, and new hosts that sandboxed commands try to connect to. So when the check is unavailable and a sandboxed command reaches for an unfamiliar host, you're more likely to get a question than a flat refusal. The change was described as covering "more cases", not all of them, so a refusal can still happen.